**Why these edits wait for the conversation to end**

Deleting unused instructions, holding tool definitions back until needed and adding a tool that returns only a few fields look like different jobs, yet on the Claude API they share a scheduling rule. Each touches `system` or `tools`, which means it is applied between conversations and not during one. The three jobs illustrate the forms of the input-token latency lever: trim it, defer it and make access efficient.